Does the task require fetching pages or searching online? If not, leave both web tools of the Claude Managed Agents (beta) agent disabled. A script-writing agent that works only on code it is given is a typical case. In C#, disabling takes one entry per tool in the `Configs` of `BetaManagedAgentsAgentToolset20260401Params`: a `BetaManagedAgentsWebSearchToolConfigParams` and a `BetaManagedAgentsWebFetchToolConfigParams`, each with `Enabled` set to `false`.

```csharp
Configs =
[
    new BetaManagedAgentsWebSearchToolConfigParams { Enabled = false },
    new BetaManagedAgentsWebFetchToolConfigParams { Enabled = false },
],
```